**Q: We set our enforcement posture to "conservative" in the ip-legal profile. I assume that carries through to what the infringement triage recommends at the end?**

Yes. In Anthropic's claude-for-legal repository, the ip-legal `infringement-triage` skill says the triage should close with a routing suggestion consistent with the posture stated in your practice profile, which is aggressive, measured or conservative. The suggestion should also be consistent with the approver the profile names for the relevant type of letter. A separate profile entry, "registered in / enforce where" under `## IP practice profile`, does a different job: it determines which circuit's or jurisdiction's test Claude applies by default. Posture steers the closing routing, and that jurisdiction entry picks the default legal test.